Higher advisor costs with no drop in advice quality can point to a transcript that moves from turn to turn. In the Claude API's advisor tool (beta), the advisor model receives a quoted transcript of the conversation, and advisor-side caching depends on its prefix staying stable. Context editing that clears thinking shifts that transcript each turn and causes misses whenever its `keep` value is anything but `"all"`. The fix is `keep: "all"` on `clear_thinking`.